An office manager maintains a roster of who joined the company's Claude organization, who left, and who was promoted to a different level of access. She updates it by hand from emails, and a developer offers to automate it. He expects to need one event for arrivals, one for departures and one for promotions.

In the Compliance API activity feed, a single type covers all three. `claude_user_role_updated` is recorded when a user's role within the organization changes, and also when the user is added to or removed from the organization.

```
GET /v1/compliance/activities?activity_types[]=claude_user_role_updated
```

His script therefore should not label every such activity a role change, since some are joins or removals. It should also keep paging until `has_more` is `false`, because a page can hold fewer than `limit` activities while more remain.